**Q: How do BAAs interact with EFS on Google Cloud? Does it matter who the agreement is with?**

It matters, and each case brings its own restriction. For Enterprise Frontier Safeguards (EFS, beta) on Claude models on Google Cloud (Google managed), the rules on a Business Associate Agreement (BAA) are:

- **BAA with your cloud provider:** this doesn't change what traffic is allowed. Don't use EFS for traffic that includes protected health information (PHI), agreement or not.
- **BAA with Anthropic:** EFS is not currently available to your organization on this platform.

The first rule limits which traffic may use EFS, while the second decides whether your organization can get EFS on Google Cloud in the first place.